The maintainer of a desktop developer tool packs a sandboxing library into her app's bundle and ships the library's Java helper file in a separate folder. She needs the sandbox to know where that file ended up so Java programs get it.

In Anthropic Sandbox Runtime (srt), this is the job of `javaAgentJarPath`, available on macOS and Linux. It takes the absolute path to `srt-proxy-agent.jar`, the JVM agent that srt injects via the `JAVA_TOOL_OPTIONS` environment variable.

```json
"javaAgentJarPath": "/opt/mytool/srt-proxy-agent.jar"
```

Only consumers that bundle sandbox-runtime and ship the jar separately, as she does, need this option. Someone who installs the package normally with `npm install -g @anthropic-ai/sandbox-runtime` can leave it unset, because a normal npm install finds the jar under `vendor/java-proxy-agent/`.